A freelance developer has built a Claude Code plugin that three clients use, and each client wants it to behave a little differently in their own project. She is looking for official guidance on where a plugin should keep per-project options.

Anthropic's GitHub repository anthropics/claude-plugins-official includes the plugin-dev toolkit, a set of seven skills for building Claude Code plugins: hook-development, mcp-integration, plugin-structure, plugin-settings, command-development, agent-development and skill-development. The one she needs is plugin-settings, version 0.1.0, stored at `plugins/plugin-dev/skills/plugin-settings/SKILL.md`.

That skill documents the `.claude/plugin-name.local.md` pattern. A plugin's configuration goes into a single file that opens with YAML frontmatter (a block of key-value settings between `---` lines) and continues with markdown content. Each client's project can then hold its own copy of the file with its own values.